# How to audit one session in openshell-policy

This procedure reconstructs what a Claude Managed Agents session did on the network under the openshell-policy quickstart (anthropics/claude-quickstarts), which runs session tools in OpenShell sandboxes. The session id is the join key throughout.

1. **Begin with the ledger.** `state/ledger.jsonl` holds decisions, grants, promotions, shrinks and dispatches, together with proof results and policy digests.

2. **Join the OCSF records.** These are the sandbox supervisor's allowed decisions, stored under `state/ocsf`. Match them through `unmapped.managed_agents_session_id`; sandbox labels carry the session id too. Know which route supplied them. With OpenShell 0.1.2's docker driver it is the collector, `agentpolicy collect-audit`, because the supervisor writes no JSON files there. Where it does write `/var/log/openshell-ocsf.*.log` (with `ocsf_json_enabled`), `agentpolicy ingest-ocsf` stores them and deduplicates on `metadata.uid`.

3. **Check for gaps.** An `audit_gap` means the gateway reported skipped lines or could not resume from the collector's saved cursor, after a restart or after its buffer moved on. The collector retries through outages, and after losing a cursor it replays what remains buffered, so some events may appear twice and overstate use. `shrink`, which removes unused grants, refuses a window with a gap in it.

4. **Read the denials.** Open `state/denied/<profile>/<session>.jsonl`, where the profile is the kind of agent. Use this file and not the gateway's copy, an in-memory buffer that a restart, a sandbox deletion or an agent's extra traffic can empty of denials. The lines are unparsed and partly the agent's own text. They inform people only: `promote` and `shrink` cannot read them. Filesystem denials will be absent because OpenShell does not log them.

5. **Add the transcript.** Join it by session id as well. A join at the level of individual tool calls is not yet possible.